The maintainer of a game-localization pipeline sees that her translation agent is pinned to one particular revision of its glossary instructions. Newer revisions exist, but she wants to look up exactly the one named in the agent's configuration.

In Claude Managed Agents, those instructions are a custom skill, and the pinned revision is a skill version. The Claude Platform Skills API fetches one version through the Get Version operation, which needs both the skill ID and the version in the path:

```
GET /v1/skills/{id}/versions/{version}
```

She replaces `{id}` with the skill's ID, such as `skill_abc123`, and `{version}` with the version number from the agent's skill reference. Dropping the last segment gives `GET /v1/skills/{id}/versions`, which lists the skill's versions. Dropping `/versions` as well gives `GET /v1/skills/{id}`, which retrieves the skill.